**What does a federation rule check on an AWS STS token?**

*I've done OIDC federation elsewhere, so I know subject formats vary. For Claude API rules that accept AWS STS tokens, what am I matching on?*

Match two things. The first is the audience that your workload passes to the STS `GetWebIdentityToken` API, such as `https://api.anthropic.com`. The second is the calling IAM role's ARN, which the token carries in its `sub` claim in the form `arn:aws:iam::<account>:role/<role-name>`. In an Anthropic federation rule for Workload Identity Federation (WIF), these go in the `match` object as `audience` and `subject_prefix`. For a role named `inference-worker` in account `123456789012`, that part of the rule reads:

```json
{
  "match": {
    "subject_prefix": "arn:aws:iam::123456789012:role/inference-worker",
    "audience": "https://api.anthropic.com"
  }
}
```